Whether a client joins a Zoom Video SDK session as host or as participant is written into its JWT as a number: 1 means host and 0 means participant. In the Session Join Pattern guide from the partner-built Zoom plugin, the Python and Node.js generator functions both use 1 unless told otherwise, so a participant token needs an explicit 0:

```python
jwt_token = generate_video_sdk_jwt(SDK_KEY, SDK_SECRET, SESSION_NAME, role_type=0)
```

The payload claim that carries this number is `role_type`.